**The echoed `user.tool_confirmation` starts an `"ask"` custom tool**

The server's echo of a `user.tool_confirmation` event is the signal to start a custom tool (one your code runs) whose `evaluated_permission` was `"ask"`. In a Claude Managed Agents session with async tools, where the agent works on while calls run, the Python client stores such a call by event ID. It starts the call when the echo's `tool_use_id` matches, its `result` is `"allow"`, and the call has no result yet.

```python
# asked: calls by event ID; closed: IDs with a result; run(): executes the tool
if event.type == "user.tool_confirmation":
    call = asked.pop(event.tool_use_id, None)
    if call and event.result == "allow" and call.id not in closed:
        threading.Thread(target=run, args=(call,)).start()
```